An agent halfway through a long code migration stops making model calls, yet its Claude Managed Agents session still exists and has not been terminated. A spending cap explains this behavior. For a session created with a budget, the platform checks before every model request whether consumed list cost has reached the limit, and it pauses the thread when the answer is yes. Pausing takes the place of both overspending and shutdown. The idle session reports the cause as `stop_reason: budget_reached`.